Before a schema from a file or an OpenAPI spec goes to the Claude API as a raw JSON schema for structured outputs, check each place where it defines an object, outer and inner alike. All of those objects need one setting in common: `"additionalProperties": false`.

```json
{
  "type": "object",
  "properties": {
    "contact": {
      "type": "object",
      "properties": {"email": {"type": "string"}},
      "required": ["email"],
      "additionalProperties": false
    }
  },
  "required": ["contact"],
  "additionalProperties": false
}
```